**Q: Apart from creating and patching, which document tools does the Sanity connector give Claude? I care about lookups, drafts and publishing.**

Five more document tools appear in the Sanity connector's list on the Claude marketplace: `get_document`, `query_documents`, `publish_documents`, `discard_drafts` and `create_version`. Going by the names, `get_document` and `query_documents` are the lookup tools, `publish_documents` and `discard_drafts` concern publishing and drafts, and `create_version` concerns versions. They sit alongside the four creation and patch tools, which come in JSON and Markdown variants, so nine of the connector's 24 tools deal with documents in Sanity.